**Which Zoom Video SDK for Web events cover screen sharing, and what are the payloads?**

There are four. The active state of a share comes through `active-share-change`, with `{state: 'Active'|'Inactive', userId}`. A change in a peer's share raises `peer-share-state-change`, with `{action: 'Start'|'Stop', userId}`. The field names differ between those two: the first uses `state`, the second uses `action`. When a share is stopped passively, `passively-stop-share` fires and carries a `PassiveStopShareReason`. Size changes in the shared content arrive through `share-content-dimension-change`, whose payload is `{width, height, type}`.